Ravi's company uses Claude through its AWS setup, and he has inherited a shell script that saves MCP server tokens by posting to `api.anthropic.com`. He needs to know which address to put in its place. On Claude Platform on AWS, a vault credential (a stored secret in the Managed Agents beta) is created with a POST request to this URL:

```bash
https://aws-external-anthropic.$AWS_REGION.api.aws/v1/vaults/$VAULT_ID/credentials
```

The AWS region is part of the hostname, between `aws-external-anthropic.` and `.api.aws`, so Ravi sets `AWS_REGION` before running the script. The path, `/v1/vaults/$VAULT_ID/credentials`, matches the Claude API path, with `VAULT_ID` identifying the vault to create the credential in.

Swapping the URL is only part of the change. The AWS example also signs the request with AWS SigV4 instead of sending an Anthropic API key, and passes the workspace in the `anthropic-workspace-id` header.